A network administrator preparing devices for Claude Desktop on 3P with `inferenceProvider` set to `anthropic` may need to make two groups of hosts reachable. The first group is `api.anthropic.com`, `platform.claude.com`, `hcaptcha.com`, `*.hcaptcha.com`, and `challenges.cloudflare.com`. The second, `api.workos.com`, `auth.workos.com`, and `sso.claude.com`, matters where people use single sign-on to log in to Claude Console. Both lists are the host requirements for the Claude Console sign-in authentication approach.